**`/rewind` in Claude Code**

`/rewind` lets you undo a change from Claude Code when the whole change is wrong. Run the command, or press Esc twice on an empty prompt, then pick the prompt that produced the change and choose **Restore code and conversation**.

```
/rewind
```

The rollback has a limit: files changed only by shell commands that Claude ran, such as a package install, aren't rolled back.